Before fixing something on a GitHub pull request, Claude Code's PR Steward agent posts a comment, for example saying what it plans to do, and it posts another once the work is done. These are progress comments, and their phrasing differs from case to case because Claude writes them. A separate comment marks the moment the agent first starts on the pull request. That opening comment carries the heading **Claude PR Steward**.